**MCP's server isolation principle**

One design principle of the Model Context Protocol (MCP), specification version `2026-07-28`, is that servers should not be able to read the whole conversation, nor "see into" other servers. A server receives only the contextual information that is necessary, while the full conversation history stays with the host, the process that contains and coordinates the clients. Each server remains isolated. The host controls cross-server interactions and enforces the security boundaries.